A systems administrator, Fatima, is asked to open a port so that staff across the company can reach a teammate's research agent. Before changing the firewall she looks for a login setting or token check and finds none.

She is right to stop. The agent runs behind `hosting/server.py` from the Claude Cookbook recipe "Hosting your agent", a Python FastAPI app around a Claude Agent SDK agent, and that server has no auth at all. Its docstring says so loudly. On `POST /sessions/{session_id}/messages` it validates that `session_id` has the right format, and otherwise it trusts the caller.

Authentication belongs to the gateway, the component that sits between callers and the agent container. Fatima should route staff traffic through such a gateway instead of exposing the server directly. Tier 3 of the recipe, the Kubernetes deployment, shows where the gateway is placed.